A nonprofit that coordinates food-bank deliveries runs its Claude Enterprise MCP tunnel on a single host with Docker Compose. After a suspected intrusion, the Owner has archived the tunnel, and the volunteer developer needs the stack off at once. She remembers starting a second project from the same folder months ago.

In the install's deployment directory, the compromise response stops the stack with:

```bash
docker compose down -t 0
```

Every other project from that directory gets its own command:

```bash
docker compose -p <name> down -t 0
```

`docker compose ls -a` shows which other projects exist. These commands cut open calls. They belong right after the archive, because stopping earlier could leave an attacker's tunnel client as the only one connected. If the saved log files haven't been copied to a safe system yet, she does that next.